The Enterprise Frontier Safeguards (EFS) beta, which gives eligible organizations Zero Data Retention on Claude's most capable models, is made available under the agreement an organization has with Anthropic. Examples of such agreements are the Internal use only terms, the Commercial Terms of Service, and the Service Specific Terms. Getting EFS for the organization's own use is one path, and a separate path exists for an organization that wants to offer EFS to its own customers.